Yesterday a developer at a board-game publisher kicked off an agent that proofreads rulebooks, then closed the window that showed the run's identifier. Today he wants to attach to it from his terminal and doesn't know what to type after the command name.

`ant beta:sessions connect`, available in `ant` CLI version 1.32.0 or later, takes the ID of a Claude Managed Agents session in his own workspace. An ID looks like `sesn_011CZkZAtmR3yMPDzynEDxu7`. It appears in three places: the response returned when the session was created, the output of `ant beta:sessions list`, and the Claude Console. With the create response gone, listing sessions is the route that keeps him in the terminal:

```bash
ant beta:sessions list
ant beta:sessions connect sesn_011CZkZAtmR3yMPDzynEDxu7
```

He copies the proofreading session's ID from the list output and passes it to the second command in place of the example.